**Q: My understanding is that if I pick the job ID myself when submitting a BigQuery job, the submission becomes idempotent. Have I got that right?**

Yes. The bigquery-api skill in Anthropic's claude-tag-plugins repository states that supplying `jobId` makes the insert idempotent. The method is `jobs.insert`, which submits a BigQuery job asynchronously through `POST /projects/{p}/jobs`, with `{p}` standing for the project. The body has this shape:

```
{"configuration":{...},"jobReference":{"projectId","jobId","location"}}
```

The `configuration` object describes the job, and `jobReference` holds `projectId`, `jobId` and `location`. Your chosen ID goes in the `jobId` field inside `jobReference`.